**I uninstalled the plugin that was holding a dependency to `~2.1.0`. Do I have to unpin the dependency by hand somewhere, or does it stay stuck?**

There's nothing to unpin. In Claude Code, a dependency's version range comes from the installed plugins that declare it. When you uninstall the last plugin that constrains the dependency, it is no longer limited to any range, and on the next update it resumes tracking its marketplace entry.

The word "last" matters here. If another installed plugin still declares a range on the same dependency, that range continues to apply after you remove the first plugin.